**Wording a prompt for JSON extraction from an image**

Two requests open the instruction that the March 2024 Claude Cookbook LlamaIndex multi-modal example uses for reading a stock-trade screenshot with `AnthropicMultiModal`: get the stock information in the image, and pick just one fund. Its final line sets the format: "Make sure the answer is a JSON format corresponding to a Pydantic schema. The Pydantic schema is given below."

```python
prompt_template_str = """\
Can you get the stock information in the image \
and return the answer? Pick just one fund.
Make sure the answer is a JSON format corresponding to a Pydantic schema. The Pydantic schema is given below.
"""
```

The Python variable that stores this text is `prompt_template_str`.